A log that has not grown since your last check, and a stored checkpoint that covered no entries, both need handling in a verifier for the beta Access Transparency transparency log. When your stored tree size matches the latest one, the Compliance API answers with the empty proof. When the stored size is 0, take the latest checkpoint as it is, because any log is an extension of the empty log. Both cases concern `from` on `GET /v1/compliance/transparency_log/consistency`.